**Q: What goes over the wire when I set `userProfileID:`? I use a relay and need to know what to forward.**

When you pass `userProfileID:` to `ClaudeLanguageModel` in Claude for Foundation Models (the beta Swift package for the OS 27 betas), every request carries the ID in the `anthropic-user-profile-id` header, along with the `user-profiles-2026-08-18` beta.

```swift
ClaudeLanguageModel(name: .opus5_5, auth: auth, userProfileID: profileID)
```

With `.proxied` auth, where your own backend relays requests and adds the credential, the relay has to forward both headers: the profile ID header and the one carrying the beta. The API checks the ID, so an unknown ID fails the request. Use an ID that your backend created through the `/v1/user_profiles` endpoints.